A policy analyst shares an office with a software developer who delegates work to Claude all day. She writes briefs and digs through reports, never code, and wonders whether the same style of help exists for her.

Anthropic offers two products for these two kinds of work. Claude Code is built for software engineering: writing, debugging, and shipping code. Claude Cowork is built for non-coding knowledge work, such as research, analysis, document creation, and other multi-step tasks. Her briefs belong in Cowork, and her colleague's bug fixes belong in Claude Code.

The two are related underneath. Cowork uses the same agentic approach as Claude Code, meaning Claude takes a goal and works through the steps itself instead of only answering a question.